`aws sso login` signs you in to AWS through your browser so that you can call Claude in Amazon Bedrock.

```bash
aws sso login
```

Once you finish in the browser, the terminal prints a line starting "Successfully logged into Start URL", and the AWS CLI holds your credentials. Credentials are short-lived keys that prove to AWS who you are. They expire, and when they do, you run the same command again to get new ones.